Ten new hires start at a software vendor's Lisbon office next week. Carlos, who writes the onboarding scripts, has to place them in the right geographic grouping of the support system and check who is already in it.

In the Zoom Contact Center API, a region's membership lives on one path, and the HTTP method decides the action:

```
GET  /contact_center/regions/{regionId}/users
POST /contact_center/regions/{regionId}/users   AssignUsersToARegion
```

GET lists the region's users. POST on the same path assigns users to the region, under the operation ID `AssignUsersToARegion`. Carlos fills in `{regionId}`, runs the GET call to see the current members, and sends the POST call for the new hires. The Contact Center reference in the Zoom plugin of anthropics/knowledge-work-plugins lists both operations under the Regions tag, with the base URL `https://api.zoom.us/v2`.